**Q: Somebody at a meetup mentioned "fast mode" for Claude Fable 5.2. I'm pretty new to all this. Is it a free speed boost, and where would I use it?**

It isn't free. Fast mode gives you faster output from Claude Fable 5.2 (`claude-fable-5-2`), and it's billed at premium pricing. For context, the model's base rates are $8 per million input tokens and $40 per million output tokens, so a cost estimate built on those numbers alone will understate what fast mode costs.

As for where, fast mode applies to Messages API requests. Claude Fable 5.2's comparative latency is rated Moderate within the current lineup, and fast mode is the option for paying more to get its output sooner. The effort parameter is a separate control, which governs thinking depth, latency, and cost.